**Q: Our backend is a mix of Go and Ruby. My understanding is that the Claude SDK can produce OpenTelemetry spans in both. Have I got that right?**

Yes, both are covered. As part of Anthropic's OpenTelemetry export beta, announced on October 14, 2026, the Claude SDK emits spans in seven languages: Python, TypeScript, C#, Go, Java, PHP, and Ruby. The export covers Messages API requests and Claude Managed Agents sessions, and its traces can go to any platform that accepts OTLP, the OpenTelemetry protocol. The SDK is one of two places spans come from. Spans from the API itself require an OpenTelemetry destination added in the Claude Console.